# Questions about what an Admin API write changes

The Admin API lets admins of a Claude Console organization change workspaces, members and API keys from code. The answers use the Anthropic Python SDK, version 1.1.0 or later, where the calls sit under `client.beta.organization`.

**Does updating workspace tags wipe the ones I leave out?**
No. Tags are your own metadata on a workspace, and an update merges with them. This call adds `env`, removes `cost-center` because its value is `None`, and keeps everything else:

```python
client.beta.organization.workspaces.update(
    workspace.id, tags={"env": "sandbox", "cost-center": None}
)
```

The same method also edits the workspace's name and display color.

**Does removing someone from a workspace remove them from the organization?**
It doesn't. `workspaces.members.remove()` ends the workspace membership and leaves the organization membership intact. To alter a role without removal, use `members.update()`. Adding a user looks like this, where `teammate` is their user object:

```python
client.beta.organization.workspaces.members.add(
    workspace.id, user_id=teammate.id, workspace_role="workspace_developer"
)
```

**Can I turn a deactivated API key back on?**
Yes, by changing its status again:

```python
client.beta.organization.api_keys.update(key.id, status="inactive")  # off
client.beta.organization.api_keys.update(key.id, status="active")    # on again
```

Archiving is different, because it can't be reversed.

**If deactivation is reversible, can an audit script apply it automatically?**
Run the script as a dry run and review what it flagged first. Requests made with a key start failing as soon as that key is deactivated. A rule such as "flag keys with no expiry" matches regardless of what the key does, so a key that serves production traffic can land on the list.